**Replacing text in a file with the beta Messages API memory tool**

Swapping one piece of text for another in a file is one of the memory tool's operations in the Claude Platform's beta Messages API. The text to be found and replaced goes in `old_str`, its replacement goes in `new_str`, and `path` identifies the file being changed. The command value is `"str_replace"`, and the object type is `BetaMemoryTool20250818StrReplaceCommand`.

```
command: "str_replace"
new_str: string
old_str: string
path: string
```